Yusuf is building a generic admin command-line tool for his company's Anthropic organization. Every command follows the pattern "resource name, then ID." When he reaches the organization's compliance configuration, he cannot work out which ID the command should ask for.

It should ask for none. In the Anthropic TypeScript SDK, the beta resource `client.beta.organization.complianceSettings` has two methods, and neither takes an ID argument. `retrieve` reads the organization's compliance settings with a GET, and `update` changes them with a POST. Both use /v1/organizations/compliance_settings and return `BetaComplianceSettings`.

```ts
// client: the SDK client; params: the request parameters
const current = await client.beta.organization.complianceSettings.retrieve({ ...params });
const changed = await client.beta.organization.complianceSettings.update({ ...params });
```

The parameter object is the first and only argument. Yusuf makes the ID optional in his tool and offers just two subcommands for this resource, one to show the settings and one to change them.